**Fields of an External Storage object**

An External Storage object in the example response of the Claude API's beta List External Storage endpoint (`GET /v1/organizations/external_storage`) has nine fields: `id` (prefixed `estrg_`), `created_at`, `updated_at`, `display_name`, `provider_config`, `setup_template_version`, `status`, `type` and `user_profile_id` (prefixed `uprof_`). `status` is an object rather than a plain string, and `type` is `"external_storage"`.

```json
{
  "id": "estrg_01SDCCSbTxrXDpWc1phhtcfK",
  "created_at": "2024-10-30T23:58:27.427722Z",
  "display_name": "display_name",
  "provider_config": {
    "account_id": "111122223333",
    "bucket_name": "acme-safety-retention",
    "region": "us-east-1",
    "type": "aws"
  },
  "setup_template_version": "2",
  "status": {
    "type": "pending_configuration"
  },
  "type": "external_storage",
  "updated_at": "2024-10-30T23:58:27.427722Z",
  "user_profile_id": "uprof_01SDCCSbTxrXDpWc1phhtcfK"
}
```